**Which API key scope do I need to validate a marketplace zip? My key has `read:org_audit`.**

That scope won't work. Validate Plugin Marketplace Archive (`POST /v1/organizations/plugin_marketplaces/validate_archive`) accepts an Admin API key that has either the `read:plugins` scope or the `write:plugins` scope. One of the two is enough, so a key with only `read:plugins` can make the call even though the method is `POST`. The scopes `read:org_audit` and `read:compliance_org_data` do not grant access to this endpoint.

The organization matters as well as the key. The endpoint is part of the Plugins API, which serves Claude Enterprise organizations only. Claude Platform (Claude Console) organizations and organizations with HIPAA readiness enabled cannot use it.